A librarian reading the Lisbon plan that Claude drafted sees a fado venue described as a local favorite and wants to know who says so. He would also like to read more about it closer to the trip. The fix is to ask Claude to cite sources, meaning to name the pages behind each suggestion. He tells Claude: "Include sources for your recommendations—which blogs, reviews, or websites you're pulling from." With those listed, he can verify a recommendation himself and find further details later. For current reviews and travel information, web search should be enabled in Claude; the new Claude experience has no toggle for it, and Claude searches the web when it helps.